**Tools in the Claude Agent SDK**

The Claude Agent SDK embeds Claude Code's agent loop in a Python or TypeScript application. In that loop Claude evaluates a prompt, requests tool calls, receives their results, and repeats until the task is complete. Tools are what make action possible. An agent with no tools can only reply with text, while an agent with tools can read files, run commands, search code, and interact with external services.

The SDK ships with the same built-in tools that power Claude Code, and they fall into six categories.

- **File operations.** `Read` reads a file, `Edit` modifies one, and `Write` creates one.
- **Search.** `Glob` finds files by pattern, and `Grep` searches their content with regex.
- **Execution.** `Bash` runs shell commands, scripts, and git operations.
- **Web.** `WebSearch` searches the web, and `WebFetch` fetches and parses pages.
- **Discovery.** `ToolSearch` finds and loads tools dynamically, on demand, so that they are not all preloaded.
- **Orchestration.** `Agent` spawns subagents, `Skill` invokes skills, `AskUserQuestion` puts a question to the user, and `TaskCreate` and `TaskUpdate` track tasks.

The two task-tracking tools carry a condition. Some models don't get them, and on those models Claude Code provides `TaskCreate` and `TaskUpdate` only when the developer opts in.

When the built-in set doesn't cover a job, there are three ways to extend it. MCP servers connect the agent to external services such as databases, browsers, and APIs. Custom tool handlers define new tools of the developer's own. Setting sources load project skills, which package reusable workflows.